A front-end developer, Sasha, had pre-approved every one-off package run so that Claude would scaffold projects without stopping. Then the blanket approval seemed to have no effect.

Claude Desktop v6.28899.2 (2026-11-19) changed Auto mode in Code to ignore allow rules that run any package, so Auto mode's safety check decides those commands. The change covers `pnpm dlx`, `npm exec`, `yarn dlx`, `bun x` and `pnpx`. Sasha's wildcard rule is of the kind that Auto mode ignores:

```
Bash(pnpm dlx *)
```

A rule that names the package keeps working:

```
Bash(pnpm dlx cowsay:*)
```

Sasha can replace the wildcard with one rule for each package that the project uses, or let the safety check decide each command.